Cloud audit logging is how you observe Anthropic's use of a customer-managed encryption key (CMEK). The audit log in the cloud that hosts your key can record every operation Anthropic performs with it. Where such logging must be switched on, the setup page for your key management service (KMS) lists that step as a prerequisite. If the log is AWS CloudTrail, be aware that some of the entries are expected errors.